**Ask Analytics connector: what tools does it expose?**

Two. The Ask Analytics connector, which connects Claude to Rystad Energy's analytics library, lists these tools on the Claude marketplace:

- `get_latest_sync_date`
- `get_relevant_documents`

Their names line up with the two functions that the listing describes. One function reports when the library was last synced, so users can tell how current the material is. The other finds relevant Rystad documents by query, with optional date filters, and returns their key content and metadata.